**The upgrade path to self-hosted Claude Managed Agents 0.20.0**

The upgrade procedure for self-hosted Claude Managed Agents takes a deployment to the current release, 0.20.0, in one move. It covers both Kubernetes and Docker Compose and accepts any earlier release as the starting point. A deployment on 0.17.0, for instance, goes straight to 0.20.0 without installing 0.18.0 first. The release you are starting from appears in the name of the archive you installed from.